A missing region causes an error in the beta SDK clients for Claude Platform on AWS, such as Python's `AnthropicAWS` or TypeScript's `AnthropicAws`, because they have no default to fall back on. The region serves two purposes: SigV4 request signing and constructing the base URL. A client can run without a region when it authenticates with an API key and takes its base URL from the `ANTHROPIC_AWS_BASE_URL` environment variable.